**Zoom won't validate my chatbot's endpoint URL when I save it. I thought any successful response was enough to pass. Isn't it?**

It isn't, because the format of the response matters. According to the Team Chat webhook guide in the Zoom plugin (anthropics/knowledge-work-plugins), URL validation fails when the response format is incorrect, and the fix is to return both plainToken and encryptedToken.

Validation is part of the one-time setup. When you save your Bot Endpoint URL in Zoom Marketplace, Zoom sends a validation request, and the `endpoint.url_validation` event fires whenever the URL is configured or changed. Your server needs to answer that request with the two values, plainToken and encryptedToken. The guide lists successful validation of the endpoint URL first among its signs that a webhook is working.